VideoDB's connector for Claude works with live video as well as recorded files. Its marketplace listing says it connects RTSP feeds, which carry live video, for continuous analysis and indexing. It can then search recorded moments and send event alerts to a webhook, an address for receiving the alerts that the user configures.